An engineering director likes the incident report that a workshop agent generates, but her leadership reads only the first page. She wonders whether someone must now edit the code that lays out the document.

Nobody has to touch layout code. Part 4 of Anthropic's "Ship Your First Managed Agent" workshop offers an optional prompt for Claude Code:

```
make the postmortem open with a one-page exec summary
```

She then starts a new session and asks again for the postmortem PDF. The `postmortem-report` skill only says what a postmortem must contain, and the agent, on `claude-opus-5-5` by default, writes the PDF-building code itself, so it rewrites its own layout. A skill is a folder of instructions published as versions, and editing the folder publishes a new version of the skill.